A clinical operations manager receives a finished protocol draft produced with Claude and has to build a checklist of what must happen before the study can go ahead.

The clinical-trial-protocol skill in Anthropic's `anthropics/healthcare` repository lists these items as required before proceeding with a clinical study. A biostatistician must review the protocol and validate the sample size. An FDA Pre-Submission meeting must take place, and the IRB must review and approve the study. Clinical experts and regulatory consultants must be engaged, and both the protocol and the informed consent need legal review. Site investigators must review the protocol and give input. Finally, the sponsor must complete every item marked [TBD] in the protocol. The skill requires these steps because what it generates is a preliminary protocol, not an approved one.